**Response shape, tool-input shape, or a native type**

An invoice extractor that needs Claude's whole reply to match a given JSON schema uses structured outputs. An agent whose tool arguments have to match the tool's JSON Schema turns to strict tool use in the Messages API. A developer who would rather not write the schema by hand can let the SDK generate it from a type defined in code and turn the reply into that type, which is the job of typed structured output helpers.